**An intern's inbox is a poor destination**

A summer intern at a parking-app company is handling the Claude setup for a feature that answers drivers' questions about rates. The form asks for an email address, and she starts to type her own. Her internship ends in August.

In Claude Models on Google Cloud (Anthropic managed), that contact address outlasts the setup session. Anthropic uses it for setup, which includes sending the setup link, and also for service notices. An address that the team will keep reading serves the parking app better than hers.

The address has one further use under a specific condition. When an organization enables HIPAA readiness, Anthropic also records the contact address together with the acceptance of the Business Associate Agreement (BAA).